Splitting requests between older and newer Mythos versions does not multiply the available throughput, because they all consume the same allowance. That one combined rate limit covers `claude-mythos-5-2`, `claude-mythos-5-1` and `claude-mythos-5`. Read backward, those IDs trace the lineage: Claude Mythos 5.2 followed Claude Mythos 5.1, which succeeded Claude Mythos 5, which in turn replaced the invitation-only `claude-mythos-preview`.